Being signed in to the Claude account is a condition for retrieving exported organization data. A Primary Owner of a Team or Enterprise plan who opens the export email should therefore sign in to Claude before using the link inside, since the emailed link for an organization data export downloads the data only for a signed-in account holder.